**File hosts setting for a Claude directory connector**

File hosts is found on the Settings tab of a connector in the Claude directory developer portal at claude.ai/directory/manage. It is where an author adds or removes the hosts that a directory-listed remote MCP server uses for file uploads and downloads. The author opens the connector, selects Settings, and goes to File hosts. Hosts are subject to Anthropic's approval.